A platform engineer named Tomas runs Claude Code through Amazon Bedrock. His team's repository keeps its project instructions in `AGENTS.md` and has no `CLAUDE.md` anywhere on the path, yet Claude acts as though it has never seen the rules.

The installed version is the next thing to check:

```bash
claude --version
```

Claude Code needs v2.1.277 or later to load `AGENTS.md`. That minimum isn't enough for every session, though. Before v2.1.281, some sessions couldn't load the file either, including those on Amazon Bedrock and those with telemetry disabled. Tomas sees v2.1.279, which passes the first threshold but falls short for his Bedrock setup. On such a version the fix is to update Claude Code to v2.1.281 or later.